**On-call handover: bucket duties and problem reports for EFS customers**

You are taking over support for customers who receive Enterprise Frontier Safeguards (EFS) through our platform. These notes cover storage buckets and how to classify incoming problems.

**Working with customer buckets**

- To locate a customer's bucket, use the bucket lookup.
- The setup files for customer buckets are available for review.
- When bucket setup comes up for a customer, remember that a linked workspace can be reused.
- Establish who holds the bucket. If we hold it, our team reviews the Safety Cases. If the customer holds it, they do the review and we cannot respond to those cases, although we remain their contact.

**When a bucket or key fails**

A bucket can fail its daily check, and a key can be revoked or disabled. Anthropic usually emails our organization about this, not the customer. Pass the news to a customer who holds the key or bucket, so that they can repair it in their cloud account. The email is not enough to depend on, so ask customers with their own bucket to confirm that new objects keep arriving. On Claude Platform we can also subscribe to encryption key events and customer-owned storage events.

**Classifying other reports**

Troubleshooting for EFS platforms deals with three kinds of issue, and tagging each ticket with one of them speeds up triage:

| Report | Kind of issue |
| --- | --- |
| A change we attempted was not accepted | Refused change |
| A control we expected is not there | Missing control |
| A request came back with an error | Error code |

One error has its own fixes: a 403 or 404 returned while registering an organization webhook endpoint is handled with the webhook registration fixes.